**Why does my draft from the clinical-trial-protocol skill show TBD for the NCT number? Did something fail?**

Nothing failed; the placeholder is intended. An NCT number is assigned upon ClinicalTrials.gov registration, so Step 2 (Clinical Protocol Foundation) of the clinical-trial-protocol skill in Anthropic's anthropics/healthcare repository marks it as TBD. The field belongs to the title page's metadata table, a simple markdown table with three entries: the Official Protocol Title, the NCT Number and the Document Date.

```
|Official Protocol Title:|[Full protocol title from synopsis]|
|---|---|
|**NCT Number:**|[TBD - to be assigned upon ClinicalTrials.gov registration]|
|**Document Date:**|[Current date in DD-MMM-YYYY format]|
```

The title is the full protocol title taken from the synopsis, and the date is the current date written in DD-MMM-YYYY format.